`requestState` is the optional string that a Model Context Protocol (MCP) server can place in an `InputRequiredResult`, the response that says a request needs more input, under proposal SEP-2322, Multi Round-Trip Requests (created 2026-02-03). The client must treat the value as an opaque blob and must not interpret it in any way. Its job is to echo the string back when it retries the original request. If the server sent `"requestState": "foo"`, the retry carries `"requestState": "foo"`. Because the state travels through the client, the server can remain stateless.